**Agents and subagents in Claude Code: what the April 2026 releases changed**

An agent definition in Claude Code starts with frontmatter, a block of keys that configures the agent. Passing `--agent <name>` runs that agent as the main-thread agent, meaning that it drives the session itself. Two consecutive releases widened what the frontmatter did in this mode. Version 2.1.116 (April 20, 2026) made the agent's `hooks:` fire under `--agent`. Version 2.1.117 (April 22, 2026) followed by loading the agent's `mcpServers`, its Model Context Protocol (MCP) servers, for main-thread agent sessions. An agent that relies on both keys under `--agent` therefore needs 2.1.117 or later.

Subagents, the agents to which a session hands work, changed in two ways. With 2.1.113 (April 17, 2026), a subagent that stalled mid-stream failed with a clear error after 10 minutes, where it had previously hung silently. With 2.1.117, forked subagents could be enabled on external builds through the environment variable `CLAUDE_CODE_FORK_SUBAGENT=1`.

The following commands check the installed version and then start a main-thread agent with forked subagents enabled:

```bash
claude --version
CLAUDE_CODE_FORK_SUBAGENT=1 claude --agent <name>
```

The `/loop` command also became easier to follow and to stop in 2.1.113. Its wakeups were displayed as "Claude resuming /loop wakeup", and pressing Esc cancelled any wakeups that were still pending.